**Q: If I send a second message to a session in the claude-quickstarts OpenShell demo, the files my agent wrote earlier should still be there, right?**

Yes. The NVIDIA OpenShell sandbox belongs to the session, not to the work item (the queued job the host claims). When the worker exits, the host script `on-work.sh` stops the sandbox. Stopping kills every process inside and keeps `/workspace` and `/tmp`, so files survive but background processes do not.

Another message to the session produces a new work item, which restarts the same sandbox with a new session token. According to the demo's README, creating or restarting a sandbox took under a second in testing.